Hannah has two Google accounts, one for her pottery studio and one for family mail. She wants Claude's help with studio orders and wonders how far it can reach once she signs in.

Claude's Gmail connector sets clear limits. Hannah authenticates directly with her Google account, and Claude accesses only data from the account she connected. It retrieves the minimum information needed to answer her question. Her existing Gmail permissions apply, so Claude can search only the email that she can access.

The practical step comes at sign-in. After she selects **Gmail** in the Connectors directory at claude.ai/customize/connectors and selects **Connect**, **Connect to Claude**, or **Add**, she signs in with the studio account and grants the requested permissions. The family account, left unconnected, is not accessed through the connector.